From Python, sending a prompt to `claude-opus-5-6` on a linked customer's bill looks almost like a normal Messages call. You add the Linked billing beta flag, the customer's user profile ID and a policy naming the profile as payer, then read the text blocks of the reply. A second organization of your own, linked as a test customer, pays real money for such calls just as any customer would. The method is the beta one, `client.beta.messages.create`:

```python
client = anthropic.Anthropic()

message = client.beta.messages.create(
    model="claude-opus-5-6",
    max_tokens=1024,
    messages=[{"role": "user", "content": "Summarize this order history."}],
    betas=["user-profiles-billing-2026-10-01"],
    user_profile_id="uprof_01HV9Z",
    billing_policy={"type": "billing_policy", "bill_to": "user_profile"},
)

for block in message.content:
    if block.type == "text":
        print(block.text)
```